**Q: I'm curious about the development side. Did working closely with Anthropic change how quickly Slack's teams could try out ideas?**

According to Samuel Messing, VP of Engineering for search and AI at Slack, it did. Anthropic's customer case study on Slack quotes Messing: "Slack's close collaboration with Anthropic has helped our Engineering and Product teams accelerate prototyping and model testing." Messing added a second point about the results in the product: "By leveraging Claude's advanced AI capabilities, we've been able to create meaningful improvements across the Slack platform." The speedup Messing describes applies to two activities, prototyping and model testing, and to both the Engineering and Product teams at Slack.